A birdwatching app needs an assistant that reads a handful of known species pages, whose addresses the team already has, without running searches of its own. The Java developer expected a single on/off switch for internet use.

Claude Managed Agents (beta) treats the two web tools separately, and the Java SDK has one config class for each. `BetaManagedAgentsWebFetchToolConfigParams` covers `web_fetch`, while `BetaManagedAgentsWebSearchToolConfigParams` covers `web_search`. Each takes `.enabled(...)` and joins the agent toolset through its own `.addConfig(...)` call:

```java
BetaManagedAgentsAgentToolset20260401Params.builder()
    .addConfig(BetaManagedAgentsWebFetchToolConfigParams.builder().enabled(true).build())
    .addConfig(BetaManagedAgentsWebSearchToolConfigParams.builder().enabled(false).build())
    .build()
```

Fetching is turned on here because this job, as described, needs the web. A general-purpose or open-ended agent would set both to false.